# Worked example: testing a developer's laptop that already had Claude Code

Dana administers Macs at an agency with early access to Claude Code in Claude for Government. Before deploying widely, she tests one laptop. Signed in with her administrator account, she places the managed settings at `/Library/Application Support/ClaudeCode/managed-settings.json`. The checks are meant to run as an ordinary user, so she hands the machine to Luis, a developer who has used Claude Code on it before.

Luis runs `claude`, and it exits before he can sign in:

```text
Administrator policy requires a Cloud gateway sign-in on this machine
```

This message points to a credential left from earlier use. Dana works through the candidates: `ANTHROPIC_API_KEY` or `ANTHROPIC_AUTH_TOKEN` in the environment, an `apiKeyHelper` entry in his settings, or a saved Claude Console key. A variable or helper entry has to be removed. Luis has neither, so he clears the saved key from a terminal and starts over:

```text
claude auth logout
claude
```

Because he has used Claude Code on this device, he enters `/login` at the prompt. The **Cloud gateway** screen appears with the agency's gateway address and no other sign-in choice, which is what a correctly configured device shows.

After finishing sign-in in the browser, Luis runs `/status` inside Claude Code. Dana looks for three values and finds them all. **API provider** says **Cloud gateway**, **Gateway URL** matches the address she deployed, and **Enterprise managed settings (remote)** is listed under **Setting sources**.